The five areas of an eval health audit each put one question to a Claude API evaluation suite. Task design asks whether the cases are right. Harness design asks whether the scaffolding is right. Metrics hygiene asks whether cost and latency are measured correctly. Grader design asks whether the scoring is right. The fifth area asks whether the eval can detect the change being sought, that is, whether it has enough signal for the decision.